The upgraded Anthropic Console arrived with three additions, according to Anthropic's announcement. First, developers could share prompts and collaborate on them with teammates directly inside the Console. Second, the Console gained support for Claude 3.7 Sonnet, which was Anthropic's latest model at that time. Third, users could control the budget for extended thinking, the mode in which Claude 3.7 Sonnet produces step-by-step thinking that is visible to the user.